An engineering manager has three scripts that feed notes to Claude when a Claude Code session starts: coding conventions, open tickets and a release calendar. Each is about 6,000 characters long. She wonders whether the three together are too much text.

These scripts are Claude Code hooks on the `SessionStart` event. A hook's `additionalContext`, `systemMessage` and `initialUserMessage` strings, and its plain stdout, are capped at 10,000 characters. The cap is not shared. Claude Code measures each string on its own, even when several hooks run for the same event, so her three 6,000-character outputs each fit.

The way a hook delivers text affects the measurement. With JSON output, every field is measured separately, so `additionalContext` (text for Claude) and `systemMessage` (a warning for the user) each get 10,000 characters. Plain stdout is measured whole, so merging her notes into one 18,000-character printout would exceed the cap.